The Messages API tool loop with thinking carries a status of stable. In this exchange Claude thinks, requests a tool and then gets the result. It is eligible for ZDR (zero data retention), with restrictions applying to Covered Models. Anthropic lists it as stable on each of these platforms: the Claude API, Amazon Bedrock, Amazon Bedrock (bedrock-runtime), Claude Platform on AWS, Claude Models on Google Cloud (Anthropic managed), Claude Models on Google Cloud (Google managed) and Microsoft Foundry.